`s3:ListBucket` is granted on the Amazon S3 Case bucket for Enterprise Frontier Safeguards (beta) and should be limited with an `s3:prefix` condition, because the rest of `transcripts/` can hold requests that don't lead to a Safety Case (Anthropic's request to investigate messages). A reader pairs it with `s3:GetObject` on the prefix and `kms:Decrypt` on the bucket's key. Reviewers who write response files need two more permissions: `s3:PutObject` on `review-responses/*` and `kms:GenerateDataKey` on the key.